Comparing against Claude Sonnet 5.6 makes sense once a Claude Haiku 5.5 workload seems to need more than `high` effort. Look at speed, cost and performance on both models, and confirm with evals that the extra effort improves quality at all. Thinking must stay adaptive up there, by sending `thinking: {"type": "adaptive"}` or no `thinking` field, since the Claude API rejects `thinking: {"type": "disabled"}` with a 400 error. The levels in question are `xhigh` and `max`.